**Which field to read for the ID of deleted External Storage**

After a successful delete, a Claude API client sees the same identifier in two places in the response body and needs only one of them. The right choice is `external_storage_id`. The two values never differ, and the duplicate, `id`, is marked deprecated. Both fields belong to the `BetaDeletedExternalStorage` object that the beta Delete External Storage endpoint, `DELETE /v1/organizations/external_storage/{external_storage_id}`, sends back.